**Q: I remember that when an agent in a Claude Code dynamic workflow called a `context: fork` skill, the output landed in my main chat and the agent never got it. Do I still need `background: false` to work around that?**

Not on v2.1.295 or later. When an agent in a dynamic workflow invokes a forked skill (one with `context: fork`, which runs in its own subagent), that agent waits for the result and receives it, even when the skill doesn't set `background: false`.

What you remember is the older behavior. Before v2.1.295, when the skill ran in the background, the workflow agent didn't wait for it, and the skill's result arrived in your main conversation instead of reaching the agent.